Users of Ingrid's study-group app click between pages quickly, sometimes leaving the video page before the call has loaded. She wants calls shut down when someone leaves and never started on a page that is already gone.

The React example for the Zoom Video SDK UI Toolkit in the Zoom plugin for Claude handles both. Its `useEffect` declares `let mounted = true;`. After fetching the token and importing the toolkit, the async setup checks the flag before joining:

```typescript
if (!mounted || !containerRef.current) return;
```

The effect's return function clears the flag, closes the session and then destroys the toolkit:

```typescript
return () => {
  mounted = false;
  if (uitoolkitRef.current && containerRef.current) {
    uitoolkitRef.current.closeSession(containerRef.current);
    uitoolkitRef.current.destroy();
  }
};
```

If the component unmounts during initialization, `mounted` is already false, so no session is joined. `closeSession` receives the container element and runs before `destroy()`, and both run only when the toolkit and container refs are set.